**How to change tiers or grow the corpus in the knowledge-wiki quickstart**

These steps apply to `managed-agents/knowledge-wiki` in anthropics/claude-quickstarts, a tutorial that builds a wiki from SEC filings in a Claude Managed Agents memory store. The filings come in named sets called tiers, and `core` is the default.

1. **Choose a tier.** Four alternatives to `core` exist. `quickstart` has 8 short filings around the deal, `mini` has 26 filings with less text than `core`, and `standard` has 37. `full` has all 42 filings from the deal window, which does not include the FY2022 annual report found in `core`.

2. **Empty `data_room/docs`.** The build takes in every file in that folder. If files from another tier remain, the fetch script stops.

3. **Fetch the new tier.** For example, to move to `quickstart`:

```bash
export EDGAR_USER_AGENT="your-name your-email"   # SEC asks for a contact

python3 fetch_data_room.py --tier=quickstart
```

4. **Watch the file-size cap on a larger corpus.** Each file in the memory store is limited to 100 KB. The main company's entity page and `escalations.md`, the red-flags file, reach that limit sooner as the corpus grows, and they then have to be split into linked files.

5. **Expect some overwritten lines.** Agents write directly onto shared pages and sometimes overwrite one another. The quickstart's authors report that about 5% of the lines filed to the busiest entity page lose content. They accept the loss because a shared page puts figures from different documents side by side, where agents can flag disagreements.